Imagine a tool that receives a whole document as a parameter, called from one deployment on Microsoft Foundry and another on Claude Platform on AWS. Both deployments can get the first fragment of that document sooner by skipping server-side buffering, whichever model they run, because the Messages API has the status Available for all models on each platform. The feature behind this is fine-grained tool streaming.